Prompt caching on the Claude API is normally verified by reading the usage figures from a warmed-up loop. Some projects have no such history available, which leaves nothing to inspect. A developer in that position can generate the evidence directly with a throwaway script, built in whatever stack the project already uses, that shows whether cached tokens get read. That script is called a cache probe.